**Decision guide: when legal research comes back thin in termination-review**

*The situation.* You are running the termination-review skill from Anthropic's employment-legal plugin (claude-for-legal repository), and the configured legal research tool returns few or no results for a final-pay, PTO, notice or WARN (mass-layoff notice) rule. The skill's "No silent supplement" rule tells Claude to report what it found and stop. It must not fill the gap from web search or model knowledge without asking.

*The choices.* Claude is instructed to present four options:

1. Broaden the search query.
2. Try a different research tool.
3. Search the web. Results are tagged `[web search — verify]` and should be checked against a primary source before anyone relies on them.
4. Stop and flag the point for attorney verification.

The reason for asking is stated in the skill: "A lawyer decides whether to accept lower-confidence sources."

*What the choice leaves in the plan.* Every citation carries a tag showing where it came from, and the tags may never be stripped or collapsed.

| Origin of the citation | Tag |
|---|---|
| Legal research connector | `[Westlaw]`, `[CourtListener]`, or the MCP tool name |
| Web search | `[web search — verify]` |
| Recalled from training data | `[model knowledge — verify]` |
| Supplied by the user | `[user provided]` |

*What to check first.* Citations tagged `verify` carry higher fabrication risk, so they come first. Where citations come from training knowledge, the skill names four topics as the highest-fabrication ones in termination-law memos: final-pay timing, OWBPA group/individual distinctions (OWBPA being the federal law that sets release requirements for employees 40 or over), state-specific NDA and non-disparagement rules such as CA SB 331, and NLRB positions such as McLaren Macomb.